Ten tidy lines in the top file persuaded a developer at a vineyard management startup that a consultant's harvest-report folder was ready for Claude. The same folder also holds two more markdown files and a shell script that nobody has opened.

This folder is an Agent Skill, and `SKILL.md` is only where its review begins. An enterprise review covers all content in the Skill directory: every markdown file that is referenced, plus any bundled scripts or resources.

The script needs the most attention. Files matching `*.sh`, `*.py` or `*.js` fall under the code execution indicator, rated High concern because scripts run with full environment access. Reading alone doesn't finish the job. The developer runs the script in a sandboxed environment and confirms that its outputs align with the Skill's description, which here promises a harvest report and nothing else.